Among the Important findings in the REVIEW.md of anthropics/anthropic-sdk-ruby, the Anthropic SDK for Ruby, is a certain kind of hand-written list. It is reported when it lists fields, variants or names that generated code also carries, when a missed member would cause a bug, and when there is no tripwire test, meaning a test that catches such a missed member.